Renters at a camping-gear shop say the packing-list assistant "has been flaky for a couple of weeks." The developer records nothing older than the current day and has no history to compare against. The assistant runs on Claude Platform on AWS.

Anthropic recommends logging activity on at least a 30-day rolling basis, both to understand usage patterns and to investigate issues like this one. A window of that length would cover the weeks the renters describe.

AWS CloudTrail is the tool, and the shop configures it inside its own AWS account. It can capture requests that go through the AWS gateway. Inference requests are Data events, which need explicit data event logging configuration and add CloudTrail charges. Enabling logging doesn't give AWS or Anthropic access to the shop's content beyond what is necessary for billing and service operation.